**Questions and answers: what a substance-based judge accepts**

The Claude Cookbook guide on retrieval augmented generation (RAG), published July 2, 2024, scored its system by having Claude 3.5 Sonnet compare each generated answer with a reference called the Correct Answer. The cases below come from that recorded run.

**Did the wording have to match?**
No. One reference said that an `overloaded_error` event in a Claude API stream "would normally correspond to" HTTP status code 529 in a non-streaming context. The generated answer was phrased less formally but gave the same code, 529, and Claude 3.5 Sonnet marked it correct.

**Did the layout matter?**
It did not. A question about embeddings had a reference with two cases: an unspecified format yields lists of floating-point numbers, and a format of "base64" yields Base64 encodings. The generated answer presented these cases as bullet points and passed.

**Was extra detail penalized?**
Not when it agreed with the reference. Two questions concerned prompt chaining, the practice of splitting a complex task into smaller subtasks. Their references explained that accuracy rises, and errors and inconsistencies fall, because Claude gives its full attention to one subtask at a time instead of taking on everything at once. The generated answers added points such as clarity, traceability and debugging, and both were accepted.

**What were the limits?**
Two conditions applied throughout. The answer had to keep the critical information, and it could not contradict the Correct Answer.